An "environment key" is the claude.ai admin UI's label for the secret of a Claude Code self-hosted environment, the value that a runner process reads when it starts. You get it on the second step of the environment creation wizard by selecting **Copy environment key**. claude.ai displays the secret a single time, and it expires 365 days after creation. If you lose it, you have to replace it with a new one. Self-hosted environments are available in public beta to Team and Enterprise plans.